**Two skills for working with Botify from Claude**

Working with Botify from Claude involves two kinds of task that each have their own skill. Making correct calls to the tools of Botify MCP, which links AI assistants to Botify, is handled by the skill `botify-mcp`. Running SQL queries against Botify's data warehouse belongs to the skill `botify-tables-sql`. These two skills make up the "What's included" list of the Botify plugin on its Claude marketplace page.